A company whose developers started quickly with Claude Code on the Console API may find that governance now depends on each separate machine. Security, IT and finance teams running Claude Code at scale need logins through the existing identity provider, policies for tools, files and MCP servers that reach every client without MDM software, and spending caps that flow from the organization to each user. These controls come with Claude Enterprise, which delivers the policies as server-managed settings while developers keep the Claude Code they already use.